Legacy ZDR matters to Claude Managed Agents in a single case. ZDR stands for zero data retention, and Managed Agents (in beta on the Claude API and Claude Platform on AWS) is not eligible for it as a rule. The stated exception is self-hosted Managed Agents under Legacy ZDR. Both parts of that phrase are conditions: the deployment is self-hosted, and it is under Legacy ZDR. No other exception is stated.